A shared commercial kitchen sublets stations to caterers, and its developer has been pasting contract text and loose requests into one string in no particular order. A proven layout would help.

Anthropic's Python example for sublease summaries with Claude Opus 5.6 orders the user prompt this way: the task, the list of details joined by newlines, a format sample, and the agreement at the very end.

```python
details_to_extract_str = "\n".join(details_to_extract)

prompt = f"""Summarize the following sublease agreement. Focus on these key aspects:

{details_to_extract_str}

Provide the summary in bullet points nested within the XML header for each section. For example:

<parties involved>
- Sublessor: [Name]
// Add more details as needed
</parties involved>

If any information is not explicitly stated in the document, note it as "Not specified". Do not preamble.

Sublease agreement text:
{text}
"""
```

Here `details_to_extract` is a list of strings naming what to pull out, such as parties or rent, and `text` is the agreement.